`prefix_mismatch_behavior` has no single default on the Claude API. For models with preserved thinking (Claude Fable 5.2, Claude Mythos 5.2, Claude Fable 5.1, Claude Mythos 5.1, Opus 5.5+, Sonnet 5.5+ and Claude Haiku 5.5), it governs the prefix check, which compares replayed thinking blocks with the conversation that produced them. The default varies by model and by surface, and omitting the field can mean the check is recorded but not applied. Set it explicitly to `"error"` or `"drop_block"`.